**Does the server know which messages come from me, the developer, and which come from my users?**

For the `auto` permission policy in Claude Managed Agents (beta), what matters is the event that carries the text. Content posted in `user.message` events counts as your intent, and that includes untrusted end-user input that your application relays. A request typed by a visitor and passed along this way can lead the server to allow a call.

List the tools you wouldn't let that visitor run unreviewed and put each under `always_ask`, so every call waits for your approval. This Python `tools` entry does it for `bash`:

```python
{
    "type": "agent_toolset_20260401",
    "default_config": {"permission_policy": {"type": "auto"}},
    "configs": [
        {"name": "bash", "permission_policy": {"type": "always_ask"}},
    ],
}
```